Kate Hostetler, Senior Product Marketing Manager at Miro, described her work before Claude Cowork in an Anthropic customer Q&A. Project context was scattered across Slack threads, meeting notes, emails, docs and Miro boards, and she spent more time gathering, reconciling and distributing it than thinking. She found Claude Code's learning curve steeper and the terminal intimidating, so what she first automated mostly stayed locked to her. Hostetler said Cowork closed that gap because it is collaborative and far more approachable.